**Q: For a multi-segment QuickDesign video with one consistent voice, I assume I have to bring my own voice sample for the first segment. Is that right?**

No. In the QuickDesign skill's voice-continuity workflow, segment 1 is a standard Seedance 2.0 R2V (reference-to-video) generation with native audio. You write the script into the prompt as quoted speech, for example `The person says: "..."`, and leave `--generate-audio` on, which is its default. The voice Seedance 2.0 produces for that first segment establishes "the voice" for the video. Its audio is then extracted and handed to the later segments as their voice reference through `--reference-audio`.